Rafael inherited the Claude admin duties at a design-tools company. All repositories in its GitHub organization are reviewed under one shared setting, but some teams have since asked for different timing, and he wants to see which ones differ without keeping a spreadsheet. Claude's Code Review shows this in the **Repositories** table under **Organization settings > Claude Ship** on claude.ai. After a GitHub organization is covered as a whole, meaning **Review runs** is set on its row, a repository later set differently from its organization is marked **Custom**. Rafael scans the table for that label. He should know that setting the organization's row again applies the selected option to every repository in it, individually set ones included, while repositories turned off on their own rows stay off.